# Giving a subagent a specific tool list (Python Agent SDK)

A subagent defined in the Python Agent SDK starts out with all the tools that are available to subagents unless its definition says otherwise. To give it an explicit set instead, for instance only `Read` and `Grep`, the developer lists those tool names as strings in the optional `tools` field of `AgentDefinition`.

```python
from claude_agent_sdk import AgentDefinition

searcher = AgentDefinition(
    description="Finds code relevant to a question",
    prompt="Search the code and report what you find.",
    tools=["Read", "Grep"],
)
```